The `/matter-update` skill in Anthropic's litigation-legal plugin updates the matter log at `~/.claude/plugins/config/claude-for-legal/litigation-legal/matters/_log.yaml` in two ways. It applies any field changes that came out of the update, and it refreshes the `last_updated` field:

```yaml
last_updated: [today]
```

If the user overrode the date of the event, the event date is used in place of today. The skill notes that the log tracks when the record was last touched.